**My startup call to Claude never shows up as a span, but later ones do**

*C#, Anthropic SDK. We send a warm-up request at boot and configure OpenTelemetry a few lines afterward. Is the client missing a setting?*

The client needs no extra setting. The likely cause is ordering: the Anthropic C# SDK needs the OpenTelemetry tracer provider registered before the first call that should be traced, and your warm-up request runs earlier than that. Move the provider setup above it:

```csharp
using var tracerProvider = Sdk.CreateTracerProviderBuilder()
    .AddSource("com.anthropic.sdk.csharp*")
    .AddConsoleExporter()
    .Build();

AnthropicClient client = new();
var message = await client.Messages.Create(parameters);
```

Once the provider is registered with the `com.anthropic.sdk.csharp*` source, a default `AnthropicClient client = new();` is enough for the SDK's spans to reach it.